A team deploying Claude through Microsoft Foundry can send new-messages-only turns, and so can teams on Claude Platform on AWS, on Claude Models on Google Cloud (Anthropic managed) or on the Claude API itself. Support is at beta status on each of the four. When looking the capability up, skip session threads, which are part of Claude Managed Agents and are not the same thing. The Messages API feature to look for is message threads.